An identifier, a name, an origin and two timestamps are what the Anthropic Terraform provider reports for each RBAC (role-based access control) Role. In schema terms these are `id`, `display_name`, `source`, `created_at` and `updated_at`, five attributes that a configuration can read but cannot set. They appear on every element of the `items` list of the `anthropic_rbac_roles` data source.

```hcl
data "anthropic_rbac_roles" "roles" {}

output "names_by_id" {
  value = { for r in data.anthropic_rbac_roles.roles.items : r.id => r.display_name }
}
```